Live chat in a multiplayer chess app is translated as players type. Users complain when messages lag, finance watches the bill, and the community includes speakers of both French and Yoruba. The developer picked a model at random for the prototype.

Every Claude model has multilingual support, so choosing a tier means balancing three things: multilingual quality, cost and latency. Comparing the tiers in the Models overview helps strike that balance.

Zero-shot Global-MMLU scores show how far each language sits from the same model's English result. Claude Haiku 5.5 holds 97.7% of its English score in French and 87.0% in Yoruba, while Claude Sonnet 5.6 holds 99.0% and 95.0%. All scores use adaptive thinking at the `max` effort level. They compare languages within a model and do not rank models, and gaps under about 1 percentage point are measurement noise. The developer tests candidate tiers in both languages.